Kwame syncs an access group's membership into his retail company's staff directory every night. To decide when he has everyone, his script counts the rows in each batch and stops when a batch looks smaller than usual. He would like a direct signal in place of that guess.

The response of List RBAC Group Members, a beta organization endpoint of the Claude API for RBAC (role-based access control) Groups, already carries one. Its boolean `has_more` field indicates whether there are more results in the requested page direction. When `has_more` is `true`, Kwame sends another request with the `next_page` token as the `page` query parameter; when it is `false`, he stops. Anthropic's example response shows `"has_more": false` next to a non-null `next_page`, so `has_more` is the field to test. The RBAC Groups API is available to Claude Enterprise organizations only.